**Why a Claude Tag Bundle may be absent from a listing, and which one comes first**

If a Bundle is one that Claude Tag manages for itself, it never appears when an organization lists its Bundles through the Claude API. The Bundles that do appear run from newest to oldest, and the field that decides the order is `created_at`, not `updated_at`. Both behaviors belong to List Bundles, the beta organization endpoint reached with `GET /v1/organizations/claude_tag/bundles`.